"How's my team doing?" asks Hannah, who leads eight reps at an HR software company. The team snapshot in the Common Room plugin's manager-report skill, from Anthropic's knowledge-work-plugins repository, answers that question in a fixed order.

Claude starts with context: `actions` by `["rep","week"]` over the last 8 weeks, including the current partial week. This shows who is new, dormant, bursty or collapsing, and it is read before flagging anyone.

Next come `contactsResearched`, `recordsActioned`, `tasksMarkedDone` and `tasksDisqualified` by `["rep"]`, then sequence sends per rep. Claude pulls `tasksOpen` with `time.asOf` today and again a week ago to get the change, and repeats the per-rep and send calls for the previous period.

Hannah receives one table with reps in alphabetical order, followed by two or three sentences about the team.